Players of a murder-mystery party generator asked Claude for plot twists, automated review flagged a few chats, and a reviewer found nothing wrong. The developer, whose company holds the bucket for this Amazon Bedrock client, wants to record that result along with the reviewer's initials.

The record is a Safety Case response under Enterprise Frontier Safeguards (EFS). A Safety Case is a file of flagged transcripts delivered under `review-cases/`. The all-clear answer has six fields:

```json
{
  "schema_version": 1,
  "case_id": "<id from the Case file>",
  "submitted_at": "2026-12-17T19:12:40Z",
  "determination": "no_violation",
  "policy_categories": [],
  "verdicts": []
}
```

The initials must stay out, since a response containing any other field is dropped. The developer saves the file as `review-responses/CASE_ID.json`, using the Case's ID, within 7 calendar days of the Case's arrival.